Legal teams often keep their playbooks, templates and term lists in shared document storage, and Claude can access that material where it lives. For files in Microsoft 365, Notion or Box, connect the account, and other connectors are available for further documentation sources. For files on Google shared drives, enable the Google Drive integration. These connections are optional, because the documents can also be uploaded to Claude.